**`ToolResultContent` (MCP sampling, SEP-1577)**

`ToolResultContent` is the content block that carries a tool's result in Model Context Protocol (MCP) sampling, and it belongs in user messages. SEP-1577 defined it with four required fields (`type`, `toolUseId`, `content`, `structuredContent`) and two optional ones (`_meta`, `isError`). Its `type` is always `"tool_result"`. The proposal, created 2025-09-30, has Final status and is kept as a historical record, so the current MCP specification is where the authoritative schema lives.

```typescript
interface ToolResultContent {
  _meta?: { [key: string]: unknown };
  type: "tool_result";
  toolUseId: string;
  content: ContentBlock[];
  structuredContent: object;
  isError?: boolean;
}
```